To remember what differs between versions of a text-to-SQL helper, an analytics engineer keeps a separate notes file. It has drifted out of date, and she can no longer say what `v2` altered.

The claude-api skill's full eval report viewer, generated by `build-report.mjs`, shows this beside the scores. When the report has more than one variant (an evaluated version of the app), clicking a non-baseline row in the Summary table opens a diff drawer with that variant's diff and the rationale for it.

She clicks `v1` and sees both. The drawer for `v2` opens empty, which means that variant's `change.md` / `change.patch` files are missing. She supplies them and rebuilds `report.html` from `.claude/hillclimb/<flow>/`. Each non-baseline row deserves a click before the report is handed over, since every one should show a diff and a rationale.